Business API Inbox for WhatsApp is a plugin listed in the Claude marketplace. Its maker is IniTech Software, shown on the listing as IniTech Software (TimelinesAI). The plugin lets a user manage a TimelinesAI WhatsApp Business API inbox from Claude, so the chats held in that inbox can be handled from within Claude.